**Q: CrowdSec is running on my server but I get no alerts. Can Claude's CrowdSec skill help me debug that?**

Missing alerts are one of the problems it is built to troubleshoot. The CrowdSec skill in the Claude marketplace covers three named kinds of trouble: parsing failures, missing alerts and blocking issues. For these it uses structured diagnostic steps. You start by describing the symptom in natural language, and the listing gives a troubleshooting example close to yours: "Why isn't CrowdSec detecting SSH brute-force attacks?" Another example prompt, "Check CrowdSec health and show me current metrics", asks for the state of the installation. The skill debugs the CrowdSec Security Engine from your terminal on bare-metal/systemd, Docker or Kubernetes.